The default effort level on the Claude API varies by model. Effort is the setting, passed through `outputConfig:` in the Anthropic PHP SDK, that controls thinking depth on Claude Opus 5.6, Claude Sonnet 5.6 and Claude Opus 5.5. All three default to `medium`. Claude Opus 5 differs from them, with a default of `high`.